**I sent the delete to pull our service account out of the default workspace and got a 200, so it's out now, right?**

Not necessarily. The Claude API's Remove Workspace From Service Account endpoint, `DELETE /v1/organizations/service_accounts/{service_account_id}/workspaces/{workspace_id}`, treats the implicit default-workspace membership as a special case. A DELETE aimed at that implicit membership answers with 200 but is a no-op: nothing changes, and the membership persists. For the default workspace, a 200 status is therefore no proof that the service account was removed. If the service account had an explicit membership row for the default workspace, deleting it reverts the account to the implicit `workspace_user` membership, so it remains a member there too.